**Q: I'm writing a model block list for Claude Code for the first time. Do I need to list every dated and cloud-provider variant of a model ID? And can I block `opusplan` or `best`?**

You don't need the variants. In the managed `deniedModels` setting (Claude Code v2.1.283 or later), one model ID such as `"claude-opus-5-5"` blocks that version in every spelling, including dated IDs and provider-specific IDs. To go wider, use a family alias: `"opus"` blocks every model in the Opus family. As for your second question, entries of `best`, `opusplan`, and `default` are ignored in `deniedModels`, so listing them blocks nothing. Name the family alias or the model ID that you want excluded instead.